A research administrator at a veterinary school color-codes spreadsheet cells by hand so that faculty can compare several columns, yet people still read one column at a time and miss how the columns interact.

Asking Claude in chat on Claude.ai for a grant options chart solves the reading problem. Claude folds four spreadsheet columns into position, size and color on a single chart, so all the tradeoffs are in view at once. Each funder is a dot. Long shots cluster in the upper-left, and safe bets cluster in the lower-right. The distance between those two corners is where the funding strategy sits. To get this view, she attaches the sheet and asks Claude to show which grants are long shots for big money and which are safer bets for smaller awards.